Candle makers use a Claude-based helper to work out wax and fragrance amounts, and its eval baseline has a few stubbornly low scores. The developer's instinct is to add more prompt instructions aimed at those cases.

Before round 1, the `/claude-api hillclimb` workflow for improving an app against a fixed eval calls for a grading spot-check. For a handful of the lowest-scoring baseline cases, the developer reads three things together: the model's actual output, the reasoning of the judge (the grader that scored it), and the expected value. Two questions follow. Did the judge grade fairly? Is the ground truth correct? Perhaps the helper's fragrance amount was right and the answer key holds a typo. Left in place, a wrong rubric or expected value sends every round chasing a harness fix for what is really a measurement error. Any such fault is corrected and the baseline re-graded before tuning begins.